A trivia chatbot company has used one admin credential since launch. Its developer now tries to pull the company's safety-related cases with that credential and receives a refusal, although the same value still authenticates.

The request goes to the Safety Cases API, and the age of the key matters there. A Console Admin API key (`sk-ant-admin01-...`) created before the Safety Cases API was available to the organization gets a 403 Forbidden when it requests Safety Cases. A 403 is not a status to retry unchanged.

The developer should create a new Console Admin API key while the Safety Cases API is available to the organization, then resend the request with that key in `x-api-key`. This fix is for requesting Safety Cases. A 403 on reading a flagged message can have other causes and messages, so it needs a separate diagnosis.